**Spotting an owner's approval of a connector request**

Searching the Claude Enterprise Activity Feed for `admin_connector_request_resolved` will usually miss approvals made by an owner. In claude.ai, an owner grants a connector request by adding the connector, and normally just one event results. That same event also fires when an Enterprise Admin API key approves a request via the beta Connectors API and the approval adds the connector. Its name is `mcp_server_created`.